**Case study: a town historical society indexes its newsletters**

A historical society held decades of newsletters, some as PDFs with photographs and some as typed text. Volunteers wanted a summary of every issue, with each statement traceable to its origin. Their developer planned the work in late January 2025 and matched each need to a Claude API feature.

*Issues with photographs.* PDF support analyzes both the text and the visual content of a document. It had arrived for the new Claude Sonnet 3.5 on November 1, 2024, spread to all Claude Sonnet 3.5 models on November 13, 2024, and lost its beta header requirement on December 17, 2024.

*Typed issues.* On January 23, 2025, the Messages API added plain text documents and custom content documents. The typed issues suited the plain text type.

*Traceability.* Citations, launched that same January 23, let Claude give source attribution for information.

*Volume.* Nobody needed an instant reply, so the developer chose the Message Batches API, which processes messages asynchronously and was offered at 50 percent of the standard API cost. Its beta began on October 8, 2024, and the beta header was no longer required as of December 17, 2024.

*Shared instructions.* Every request repeated the same style guide, a candidate for prompt caching, which reuses prompt content. Anthropic had optimized caching in the Message Batches API on January 10, 2025, to raise the cache hit rate.

*Tidying up.* The Message Batches API had offered a delete endpoint since December 19, 2024.